**`result.result.type` in Message Batches results**

`result.result.type` holds the outcome of a single request in a Message Batch. The Claude Cookbook's Python example for the Message Batches API (October 8, 2024) handles four values: `"succeeded"`, `"errored"`, `"canceled"` and `"expired"`. Even with the batch's `processing_status` at `"ended"`, the example tests this field for every request, and it reads `result.result.message` only in the `"succeeded"` branch. The results method is in the SDK's `beta` namespace.

```python
import anthropic

client = anthropic.Anthropic()
for result in client.beta.messages.batches.results(batch_id):
    if result.result.type == "succeeded":
        text = next(b.text for b in result.result.message.content if b.type == "text")
        print(f"Content: {text[:200]}...")
    elif result.result.type == "errored":
        print("Request errored")
    elif result.result.type == "canceled":
        print("Request was canceled")
    elif result.result.type == "expired":
        print("Request expired")
```